**Thorough at first, brief afterwards**

A chess coaching app opens each session with a deep review of the player's game. After that, players mostly ask small things such as "what was move twelve again?", and the developer would like Claude to spend fewer tokens on those without throwing away the cached conversation.

Effort is the Claude Platform setting for this. It controls how many tokens Claude spends on a response, trading thoroughness for token efficiency. The opening review can use a higher effort level and the follow-ups a lower one.

To make the switch in the middle of a session, the app uses per-message effort. It changes the effort level for later turns of the conversation through a per-message `output_config`, and it keeps the prompt cache, the stored prompt prefix that reduces processing time and cost on later requests.